The `agent` and `environment_id` arguments of `client.beta.sessions.create()` tie a Claude Managed Agents (beta) session to the two resources it uses. In this Python migration example, `agent` is an object with `type` set to `"agent"`, plus the agent's `id` and its `version`. `environment_id` takes the ID of an environment. The `agent` variable is the result of an earlier `client.beta.agents.create()` call, and `environment` is an environment that already exists.

```python
session = client.beta.sessions.create(
    agent={"type": "agent", "id": agent.id, "version": agent.version},
    environment_id=environment.id,
)
```